**Q: I've always treated the three third-party clouds as equally limited for Claude. Is Microsoft Foundry any different from Bedrock and Vertex?**

It covers more. Microsoft Foundry has message threads (beta header `message-threads-2026-08-12`) and the MCP connector, both in beta, and neither Amazon Bedrock nor Vertex AI supports them. Threads come with a caveat: combining server-side `fallbacks` with a thread is documented only for the first-party Claude API, so don't design a Foundry integration around that pairing.

Seven features remain unavailable on Foundry: Message Batches, the Models API, Managed Agents, self-hosted sandboxes, the advisor tool, `inference_geo` data residency, and OpenTelemetry API spans, which are the spans sent to destinations that you register. For any of those, use the first-party Claude API surface or choose another approach.